**Q:** My understanding is that in Claude Managed Agents the model and tools are locked to the agent, so trying a different model for a single run means making a second agent. True?

**A:** Only the first part is close. `Model`, `System` (the system prompt) and `Tools` are indeed set on the agent object, which in Go you create with `client.Beta.Agents.New`. A session can still override them: supply the `agent_with_overrides` form of the session's `agent` parameter when you start it.

The override lasts for that session only, so a one-off experiment with another model, prompt or tool set needs no second agent. An existing agent is still required, since every Managed Agents session needs one.